A list response from the Claude API that contains `first_id`, `last_id` and `has_more`, with no `next_page` in it, belongs to a different pagination family from most Claude Managed Agents (beta) lists. Endpoints in that family expect `after_id` or `before_id` on the request in place of a `page` cursor. You will meet this `after_id`/`before_id` scheme on Message Batches, on Models, and on several endpoints of the Admin API.